The server-side fallback beta and the `fallbacks` field are sent request by request on the Claude Messages API. Server-side fallback retries a refused request on another model, and a continuing conversation keeps both settings on its later calls. This Python example is a second turn with Claude Opus 5.6 that repeats them:

```python
client = anthropic.Anthropic()

response = client.beta.messages.create(
    model="claude-opus-5-6",
    max_tokens=1024,
    fallbacks="default",
    messages=[
        {"role": "user", "content": "How do I prevent buffer overflows in C?"},
        {"role": "assistant", "content": "Start with bounds checks on every copy into a buffer."},
        {"role": "user", "content": "Which copies should I check first?"},
    ],
    betas=["server-side-fallback-2026-07-01"],
)
print(response.model)
```